A private equity associate is about to insert a bold title above the median and quartile rows of a peer comparison, to set them apart from the companies listed above. The comps-analysis skill in Anthropic's anthropics/financial-services repository handles that separation differently when Claude builds a comparable company analysis. It says to leave one blank row between the last company and the first statistics row, and gives visual separation as the reason.

The skill also tells Claude not to add a header row reading "SECTOR STATISTICS" or "VALUATION STATISTICS". The layout therefore goes from company data, to a single empty row, straight to Maximum, 75th Percentile, Median, 25th Percentile and Minimum. The one-blank-row rule holds for the operating metrics part of the sheet and is repeated for the valuation multiples part.